**Q: I'm a supervisor and honestly don't know our rates or what time zone the historian logs in. Will that stall the Claude for Manufacturing setup?**

It won't. The plugin's `onboarding` skill describes not knowing an answer as very common for rates, machining data and time config alike. It tells Claude to record a marked placeholder with its assumption, put the item on the gaps list (the list of missing items and the skills they limit) and move on without blocking.

One limit applies to the historian's clock. A placeholder source clock is never acted on as verified: a skill that correlates data across it refuses and reports the alignment gap, per `reference/time-config.md`.